**Q: What is Twinkle Hub, and which places does it cover?**

Twinkle Hub is a listing in the Claude marketplace on claude.com. It puts government and parliamentary open data from seven jurisdictions into one queryable interface. The listing describes that data as legislation, court rulings, parliamentary records and procurement.

The seven jurisdictions are the United States, the United Kingdom, Taiwan, Hong Kong, South Korea, Japan and Singapore. Coverage differs among them. For Taiwan the listing names statutes, court judgments, parliamentary records, procurement and real-estate registries, while for Japan and Singapore it names the national open data catalogues.